Before approving a plugin for her studio's developers, Aaliyah, an engineering lead, wants to know at which moments it acts on its own during a Claude Code session, apart from the commands people type.

The Diversion plugin, which links Claude Code conversations to commits in Diversion and synced Git repositories, lists three components tied to session events:

- `SessionStart` runs when a session starts.
- `PostToolUse` runs after a tool call.
- `SessionEnd` runs when a session ends.

Together they cover the opening of a Claude Code session, the point after each tool call, and the close of the session. Aaliyah can also note that session recording in the Diversion plugin is off by default and is enabled through `/plugin configure diversion@diversion`.